**Which sprint is running right now?**

Diego runs the morning standup for a mobile team and is building a small bot that reports on the team's current time-boxed block of work in Linear. He guesses at the field names, writing `currentCycle` for this period and `previousCycle` for the last one.

Neither field exists. The linear-api skill reference in Anthropic's claude-tag-plugins repository says so outright and gives the real accessors in the Linear GraphQL API. The running cycle is `activeCycle` on the team:

```graphql
{ team(id: "ENG") { activeCycle { id number name startsAt endsAt progress } } }
```

For any other cycle, including the one that just ended, Diego reads the team's list of cycles with `team { cycles(filter, first) }` and picks out the one he needs from the returned `nodes`, for example by comparing the `endsAt` dates.